Seeing where ad budget gets too much or too little credit is the aim that one Claude marketplace listing gives for its attribution features. Two of those features are multi-touch attribution context spanning paid channels and research on competitors' ads placed next to the advertiser's own creatives. Both belong to Adspirer Marketing Analytics & Attribution, which reads and analyzes data without changing campaigns.